In a pull request for a wine-cellar inventory app, a developer adds comments describing how each Claude call treats data. The app's agent runs its scripts on the company's own machine. He marks the call that starts a run as "not zero-retention" and leaves the setup calls unmarked, reasoning that only conversations count.

His reviewer asks him to mark the setup calls too. The app uses self-hosted sandboxes, the beta Claude Managed Agents feature that executes tool calls on infrastructure you control. Its zero data retention (ZDR) status is "not eligible," except for self-hosted Managed Agents under Legacy ZDR, and that status spans three endpoints:

```text
/v1/agents
/v1/sessions
/v1/environments
```

The same comment therefore belongs on all three, not on `/v1/sessions` alone. He can add that sessions are stateful resources whose transcripts persist until deleted.